**Porting guide: moving a Claude Managed Agents prototype from cURL to PHP**

A prototype made of cURL commands proves the idea, but it is a poor dictionary for the Anthropic PHP SDK. Class names, namespaces, methods and fields in PHP can't be dependably worked out from a raw request body, and an SDK for another language is no better a guide. Port only with bindings you have confirmed in the PHP SDK repository or the matching documentation page.

**Dependencies.** One Composer command brings in the SDK and, next to it, Guzzle:

```bash
composer require "anthropic-ai/sdk" "guzzlehttp/guzzle"
```

**Version.** Check that the installed SDK is 1.0.0 or newer before copying Anthropic's Managed Agents examples. Earlier versions expect `type:` on most `::with()` calls, and the examples don't pass it.

**First call to port.** Creating an environment is a small place to begin. Managed Agents methods are reached through `$client->beta`:

```php
use Anthropic\Client;

$client = new Client();

$environment = $client->beta->environments->create(
    name: 'my-dev-env',
    config: ['type' => 'cloud', 'networking' => ['type' => 'limited', 'allow_package_managers' => true, 'allow_mcp_servers' => true]],
);
echo "Environment ID: {$environment->id}\n"; // env_...
```

The `config` array uses the key `'type'` at two depths. At the outer level, `'cloud'` is the kind of environment. Inside `'networking'`, `'limited'` is the networking type, and it sits beside two true-or-false keys, `'allow_package_managers'` and `'allow_mcp_servers'`.

**Confirming the port.** The returned object exposes its identifier as `$environment->id`. A printed value that starts with `env_` is the ID of the environment you just made.